# Rollout note: which Claude Desktop version to run before merging imported projects

In Claude Desktop on third-party (3P), an imported project that shares its name with an existing one is a duplicate, and **Merge into existing** folds it into the existing project. What reaches the existing project depends on the installed version.

| Version | Merge behavior from this version on | Before this version |
|---|---|---|
| 6.6395.0 | Copies the duplicate's memory notes | Doesn't copy them |
| 20.10192.0 | Shows imported instructions for review even if the existing project has its own | Deletes the imported instructions in that case |
| 20.10192.0 | Adds the duplicate's folder to the existing project if the folder holds files | Doesn't add the folder |

Claude Desktop 20.3155.0 or later also moves the folder with the files that a user added under **Files** on the duplicate's page. That folder goes to the existing project.

The instructions row matters most, because it describes a deletion. A user whose existing project has instructions loses the imported ones by merging on a version before 20.10192.0.

In the other rows, the data stays on the computer. Files that the import brought remain in the duplicate's folder, in `~/Claude/Projects` by default. That folder carries the project's name, with a number such as `(1)` added when the name was already taken by another folder. Memory notes that weren't copied also stay, but the app doesn't show them, and the user should ask an administrator to restore them.

Check disk space as well as the version. A nearly full disk stops the merge from copying memory notes even on 6.6395.0 or later.